**Questions and answers: changing a workspace's limits over HTTP**

*Which call changes a workspace's rate limits on Claude Platform?*
The Rate Limits API, which requires Admin API credentials, takes a `POST` to `/v1/organizations/workspaces/{workspace_id}/rate_limits/{rate_limit_id}`. One request sets or clears limits for one rate limit group. Claude Platform on AWS does not offer this operation.

*Where does `rate_limit_id` come from?*
Two responses supply it. The organization rate limits endpoint returns it as the `id` of the group's entry, and the workspace list endpoint returns it as the entry's `rate_limit_id`. Each organization has its own IDs, so look them up again in every organization you manage.

*What goes in the body?*
Send a `limits` array with at least one `{type, value}` entry, and name each limiter type only once. A limiter type is the quantity being limited, such as `requests_per_minute`.

```json
{
  "limits": [
    { "type": "output_tokens_per_minute", "value": 400000 },
    { "type": "requests_per_minute", "value": null }
  ]
}
```

*Which numbers are accepted?*
An integer of zero or more becomes the workspace's override, its own stored value for that limiter type.

*How do I return to the organization's value?*
Send `null`, as the second entry does. The override is removed and the workspace inherits from the organization again. If no override existed for that type, the `null` has no effect.

*Will limiter types I leave out be reset?*
No. The body above never mentions `input_tokens_per_minute`, so that limiter keeps its current value.

*When does traffic see the new numbers?*
Expect the change to take effect within about an hour. The previous values continue to limit the workspace's requests until then.